**Q: Two different messages, `DNS lookup failed` and `upstream connection failed`, in the same MCP tunnel proxy log. Do they need separate investigations?**

They share one set of checks. In a Claude Enterprise MCP tunnel, diagnose both from the proxy's pod (Helm) or the proxy's container (Docker Compose), and look at:

- the host and port set on the route
- DNS
- any firewall or network policy

A Helm install with the chart's egress policy on has one more requirement: the MCP server must be listed in the top-level value `networkPolicy.egress.mcpServers`. If the tunnel is a research preview tunnel, these checks apply on release 3.0.0 or later only.